An experienced backend developer is picking up an unfamiliar language. He would welcome practice on real decisions, but he has typed enough setup files and repetitive handlers for one career and does not want them assigned as homework.

Anthropic's learning-output-style plugin draws that line. Although it instructs Claude to request code from the user at decision points, its README lists four kinds of work that Claude will implement directly, without requesting a contribution:

- boilerplate or repetitive code
- obvious implementations with no meaningful choices
- configuration or setup code
- simple CRUD operations

The plugin directs requests toward business logic and design choices where the user's input truly matters. With it installed, the developer's configuration files and repetitive code stay with Claude, while matters such as error handling strategies or data structure decisions are the ones he would be asked to write.